**`{ asApp: true }` for `$.mcp.call` in Mods**

`{ asApp: true }` is an option to `$.mcp.call`, added for Mods in Claude Code 2.1.353 (December 18, 2026). It lets a Mod call MCP (Model Context Protocol) tools that are marked app-only. Such tools stay hidden from the model. The option and the marking look like this:

```
{ asApp: true }
_meta.ui.visibility: ["app"]
```